Adam Ward, an Anthropic field marketer, has a specific suggestion for a first Claude Code project: pick the repetitive task you spend the most hands-on time on and ask Claude to rebuild it. His reasoning, given in an August 24, 2026 article, is that you already know what good looks like for that task, so you are able to judge the output. He acknowledges that getting started can be hard when there is so much noise about what people are doing with AI.